**Review questions: speaking to Claude across devices**

**1. A user says a sentence, sees it written as a prompt, and gets no spoken reply. Which Claude feature is this?**
Dictation, which converts speech to text for entering prompts. Voice mode differs in being a complete two-way conversation where Claude answers aloud.

**2. After a voice mode conversation, what remains?**
A text transcript in chat history, saved like any typed chat. By default Anthropic deletes the recording once the speech is converted to text.

**3. Who can share recordings, and why would they?**
Users on Free, Pro, Max and Ultra plans can choose to share them to help improve voice mode and dictation.

**4. Which sharing choice governs Claude for Apple Watch?**
The one made on the iPhone. If it is "Ask each time," no prompt appears on the watch and nothing is shared. Deletion of any recording typically happens within two days.

**5. How does a Claude Code voice call begin and end on a computer?**
Open a session in Claude Desktop or at claude.ai/code, click "Talk to Claude" in the prompt box, and finish with "End call." Voice calls are in beta on Pro, Max, Ultra and Team plans.

**6. What changes on Claude Mobile?**
The call runs from a cloud session. Tap the voice mode icon (the sound wave symbol) to begin and the X to hang up. If the icon is absent, update the app.